A million output tokens cost $50 USD on Claude Fable 5.1 or Claude Mythos 5.1, and a move to the newer models brings that to $40 USD. Input falls from $10 USD to $8 USD per million tokens. Prompt cache reads drop from $0.25 USD to $0.20 USD per million tokens. The lower set of prices applies to Claude Fable 5.2 and Claude Mythos 5.2.